An attorney reviewing a potentially conflicting trademark needs a consistent record of it, and six fields make up that record in Anthropic's claude-for-legal repository. Exact characters and stylization come first, then provenance, which may be a case citation, a domain, a social handle, a state registry, a Madrid designation or a TESS registration number. The register's classes and goods-services wording, the owner, the status and any available first-use date complete the entry. The list covers marks found by search and marks the user provides, and it belongs to the `/ip-legal:clearance` skill.